**Removing a workspace from a telemetry destination in the Claude API**

*Question: How do I take a workspace off a telemetry destination? Claude API.*

Send a `DELETE` request to the Remove a Telemetry Destination Workspace endpoint, one of the Claude API's organization endpoints. It removes one workspace from the destination's workspace list.

```
DELETE /v1/organizations/telemetry_destinations/{destination_id}/workspaces/{workspace_id}
```

Fill in `{destination_id}` with the telemetry destination's identifier and `{workspace_id}` with the identifier of the workspace that should come off the list. This is the same path that the Add a Telemetry Destination Workspace endpoint uses, and the HTTP method distinguishes them: `POST` adds the workspace to the list, while `DELETE` removes it.